**Q: Which operators does a Salesforce SOQL `WHERE` clause support, and can I filter on whether a match exists in another object?**

The API reference in the salesforce plugin of Anthropic's claude-tag-plugins repository lists the comparisons `=`, `!=`, `<`, `<=`, `>` and `>=`, along with `IN (...)` and `NOT IN (...)`. `LIKE` uses `%` as its wildcard and works on strings only. `INCLUDES` and `EXCLUDES` are for multi-picklist fields. Conditions combine with `AND`, `OR` and `NOT`, and parentheses group them.

Filtering against another object is done with semi-joins and anti-joins, which place a subquery inside the condition:

```
WHERE AccountId IN (SELECT AccountId FROM Opportunity WHERE ...)
```